**`Anthropic::EnumOf` and `Anthropic::ArrayOf`**

`Anthropic::EnumOf[...]` is a complex field type in the Anthropic Ruby SDK that restricts a field of an `Anthropic::BaseModel` input schema to a limited set of values, listed between the brackets. `Anthropic::ArrayOf[Type]` declares an array, and its element type can be any type that the schemas support.

```ruby
required :cabin, Anthropic::EnumOf[:economy, :premium, :business, :first]
required :coordinates, Anthropic::ArrayOf[Float]
```

Here `cabin` accepts one of four values, and `coordinates` is an array of decimal numbers.